**Q: How long will my self-hosted Claude Code runner wait on a session that never starts up?**

Fifteen minutes by default. On a Claude Code self-hosted runner (the process that executes cloud sessions on your hosts; self-hosted environments are in public beta on Team and Enterprise plans), `--startup-timeout-min <n>` controls this. The runner releases the session's slot when its child process hasn't initialized within `<n>` minutes after cloning. Setting `0` disables the timeout.

One case counts differently. If a turn begins before the child initializes, the session holds its slot until `<n>` minutes pass with no line on the child's activity channel.

The paired environment variable, `SELF_HOSTED_RUNNER_STARTUP_TIMEOUT_MS`, takes milliseconds, so a value of `15` there means 15 milliseconds.